To make one field of an MCP (Model Context Protocol) elicitation form optional, a server declares it under `properties` and leaves it out of the `required` array. Elicitation is how a server requests additional information from the user via the client. In this contact form, the name and email are required while the age is not:

```json
{"mode": "form", "message": "Please provide your contact information", "requestedSchema": {"type": "object", "properties": {"name": {"type": "string", "description": "Your full name"}, "email": {"type": "string", "format": "email", "description": "Your email address"}, "age": {"type": "number", "minimum": 18, "description": "Your age"}}, "required": ["name", "email"]}}
```

The 2026-07-28 specification types these `elicitation/create` parameters as `ElicitRequestFormParams`, intended for non-sensitive information.